**What errors should I handle when fetching a Claude Tag Bundle's plugins through the Claude API?**

Get Bundle Plugins, the beta endpoint `GET /v1/organizations/claude_tag/bundles/{bundle_id}/plugins`, has four specific error codes, and every one of them arrives with HTTP status 403:

- `api_key_scope_missing`
- `claude_tag_writes_not_enabled`
- `compliance_configuration_restricted`
- `organization_level_scoped_api_key_required`

Since the status is identical for all four, it can't tell you which one occurred. Read `error.details.error_code` in the response body for that. The method can also return the Claude API's general HTTP errors, as any method can, so your handler needs a path for failures outside this list.